Certain words are banned from a children's spelling game, and its developer suppresses them with `logit_bias`. He also tags each call with `user` and `metadata`. His Claude trial through the OpenAI SDK raises no errors, so he concludes that all of these settings are active.

The absence of errors is misleading. Anthropic's OpenAI SDK compatibility layer, which lets OpenAI client code call the Claude API, ignores a number of OpenAI request fields. The ignored sampling and probability fields are `logit_bias`, `seed`, `presence_penalty`, `frequency_penalty`, `logprobs` and `top_logprobs`. The layer also ignores `metadata`, `user`, `store`, `service_tier`, `prediction`, `audio` and `modalities`. None of them has any effect on Claude, and `logprobs` and `service_tier` in the response are always empty. The word filter therefore cannot rest on `logit_bias` when the game runs on Claude through this layer, and no other feature should depend on these fields.